**checklist.md in the ip-legal cease-desist skill**

`checklist.md` is the post-send checklist that the cease-desist skill in Anthropic's ip-legal plugin (claude-for-legal repository) tells Claude to write once a cease-and-desist draft is approved. Its path is `<matter-folder>/cease-desist/<slug>/checklist.md`. The items are:

- final read by approver
- all `[VERIFY]` resolved
- all `[CITE]` filled and verified
- privilege markings stripped from the outgoing letter
- approver signed
- delivery method executed
- proof of delivery retained
- compliance deadline calendared
- escalation plan if no response
- matter created in `matters/` if not already